**Warning: other work continues while a call waits on you**

An agent may go on making progress, and respond to messages, even though one of its tool calls is still pending the client's approval. That is expected in Claude Managed Agents (beta) once async tools are enabled for the session. If an application depends on a confirmation step to prevent an action, it can't treat the pending call as a pause on everything. The principle is that approvals hold one call.